Signing a partnership or choosing a technology narrows future options, which makes such a decision worth recording. So is a strategic product choice about market segment or platform support, and a significant technical one about architecture, vendor selection or build vs buy. Where people disagreed, the rationale should be kept for future reference, and where later questions are expected, the context should be captured while it is fresh. For all five kinds, the stakeholder-update skill in Anthropic's product-management plugin advises writing an Architecture Decision Record (ADR).